In the integration-management skill of the corporate-legal plugin, found in Anthropic's claude-for-legal repository, the standard Day 30 workplan has six items that legal owns. The only critical one is the initial Required Consents push, which means contacting all counterparties and documenting the outreach. Four are high priority: IP assignment recordal at the USPTO for patents and trademarks, trademark assignment recording, completing tier 1 and tier 2 contract assignment analysis, and final confirmation of the insurance tail policy. Copyright assignment filing is medium priority.